# The `messages` array in the Claude API

A conversation with a Claude model is represented as an ordered list of messages, each with a `role` and `content`. The Claude API is stateless, which means that a request is answered from what it contains. An application that wants a multi-turn exchange therefore resends the entire history on every call. Message threads are the exception to this requirement.

Two rules govern the roles in the list. The opening entry must have the role `user`, so a history cannot begin with an assistant greeting. Strict alternation, however, is not demanded: when messages with the same role follow one another, the API accepts them and combines them into a single turn.

The TypeScript example below, written with `@anthropic-ai/sdk`, obeys both rules. It opens with a user message and ends with two user messages in a row.

```typescript
import Anthropic from "@anthropic-ai/sdk";

const client = new Anthropic();

const messages: Anthropic.MessageParam[] = [
  { role: "user", content: "My dog is called Biscuit." },
  { role: "assistant", content: "Biscuit is a lovely name." },
  { role: "user", content: "He turns three next week." },
  { role: "user", content: "Write a birthday card line using his name." },
];

const response = await client.messages.create({
  model: "claude-opus-5-6",
  max_tokens: 16000,
  messages: messages,
});
```

The array holds four entries but three turns, because the last two entries merge into one. The dog's name reaches `claude-opus-5-6` only because the first exchange is part of the request.

Notice the annotation `Anthropic.MessageParam[]`. It is the SDK's own type for a conversation history, and it belongs to a family that includes `Anthropic.Message` and `Anthropic.Tool`. These types are meant for all API data structures, so TypeScript projects should use them in place of locally defined interfaces with the same shape.